Meeting minutes for a housing cooperative come back half-formatted. The developer's prompt says to end the first agenda item with a bold list of owners and deadlines, and Claude Opus 4.8 does precisely that, leaving the other six items as plain paragraphs.

The model is reading the prompt as written. Claude Opus 4.8 interprets instructions literally, particularly at lower effort levels (effort is the parameter that trades capability for speed and cost), and it does not silently generalize an instruction from one item to another. An instruction meant to apply broadly needs its scope stated. A general form is:

```text
Apply this formatting to every section, not just the first one.
```

For the minutes, the developer can name the items outright:

```text
End every agenda item with a bold list of owners and deadlines, not only the first item.
```